**So for YMCA South Australia, the people side of adopting Claude took more effort than the technical setup?**

That matches the account of Regan Marshall, IT Manager at YMCA South Australia, in Anthropic's case study. "The technical implementation was straightforward," Marshall noted. "The bigger investment has been in change management." The reason Marshall gave was that AI requires a fundamentally different way of thinking about how to approach work, and that this shift takes time. The case study also lists broader adoption through phased change management among the organization's near-term priorities.